**Customer-side question: after a billed call, the spend number moved quickly but the usage figures didn't. Is something stuck?**

Probably not, because those two figures refresh at different rates. With Linked billing, a beta part of Claude Platform OAuth, the customer's organization tracks a linked app on its Linked platforms page at https://platform.claude.com/keys/linked-platforms. The app's spend this month, measured against the customer's cap, appears within about a minute. The app's cost and usage for the month update only every few hours.

For a fast check that a request was charged to the customer, watch the spend-against-cap figure. The page is open to members of the customer's organization who hold the Admin or Billing role.